The address `mcp.techpool.tech` is where a connector called Techpool connects when Claude is used for Techpool field service operations. That connector is one of a pair of included items, the second being a skill named `techpool`. Both appear under "What's included" on the Claude marketplace listing for the Techpool plugin, which bundles the connector and the skill together.